**Q: What shapes can I crop people's video into with the Zoom Layers API, and which client versions support them?**

The Zoom Apps SDK Layers API defines six values in its `ParticipantCutoutShape` type. `"person"` (v5.9.3+) cuts out the background using AI segmentation. `"rectangle"` (v5.11.0+) gives a rounded rectangle with a 30px radius. Four more are marked v5.11.3+: `"standard"`, which shows full uncropped video, `"circle"`, `"square"` and `"verticalRectangle"`. The Layers API reference in the partner-built Zoom plugin for Claude says that all shapes have 30px rounded corners except `"standard"`, which has squared corners.

```typescript
type ParticipantCutoutShape =
 | "person"
 | "standard"
 | "rectangle"
 | "circle"
 | "square"
 | "verticalRectangle"
```